**Managed settings and `enabledPlugins`**

Managed settings are the highest-precedence source for `enabledPlugins`, the Claude Code setting that declares which plugins should be on. An entry there reaches every user the policy covers. A value of `true` force-enables the plugin and `false` blocks it. No other source, whether `user`, `project`, `local`, `flag` or `--add-dir`, overrides either value.

```json
{
  "enabledPlugins": {
    "<plugin-id>": false
  }
}
```